**Blocking Claude from ending its turn while tests fail**

To keep Claude working when the test suite fails, Claude Code can run a script at the moment Claude's turn ends. A failing run produces JSON containing `decision: "block"` plus a reason, and that reason re-enters the conversation as direction to continue. Looping forever is avoided by checking `stop_hook_active` first, which allows an exit when an earlier block is already the cause of the continuation. Anthropic's subagents guide of April 7, 2026 shows this as a Stop hook, with the script at `.claude/hooks/check-tests.sh`.